When several ledger lines concern the same claim in `/math-proof:siege` (math-proof plugin), the newest one supersedes the rest, so the judge reports a change of status by adding a line. It likewise adds one for each load-bearing claim settled or opened during the round, and a RETRACT line for whatever has turned out to be wrong. These appending rules for the claims ledger come from the skill's plan brief.